**I opened `signature-verification.md` in the Zoom plugin's webhooks skill expecting the steps for checking Zoom request signatures, but it's nearly empty. Am I looking at the wrong file?**

Yes, the material is kept in a different file. In the Zoom plugin, a partner-built Claude plugin in the anthropics/knowledge-work-plugins GitHub repository, `partner-built/zoom-plugin/skills/webhooks/references/signature-verification.md` holds only a pointer. Under the heading "Signature Verification" it says that the content lives in `verification.md`, and it links to that file:

```markdown
- See: [verification.md](verification.md)
```

The link is relative, so it points to `verification.md` in the same `references` folder. That file is where the webhooks skill covers both topics: URL validation and request signature verification.